Workflow runs may still be working on a self-hosted Claude Managed Agents server after dynamic workflows (beta) have been turned off. This is expected behavior, since the shutoff doesn't stop runs that were open beforehand. You can wait for them to finish or end them yourself, knowing that an ended run can't be resumed. The tool for ending them is `end-run`, an action of `cma-server sched` that takes a session ID plus either a run ID or `--all`.